To simplify the rollout of inline policy enforcement in Claude Enterprise, an organization can use an always-allow setting called shadow mode, apply exclusions based on role, or roll out by percentage. To fit its own risk tolerance, it can adjust timeouts, failure-policy tolerance and other settings. These controls are part of inference hooks, the data loss prevention feature that Anthropic launched in beta on August 5, 2026.